Secrets, injected text and personal data that must be deleted take priority over preserved thinking, the Claude API behavior that replays earlier `thinking` blocks when the history before them is unchanged. Do not keep sending such text in order to keep the thinking valid. Remove it from `system` and `tools` in running conversations as well as new ones, and delete all the thinking blocks of those conversations. Each block can repeat the text, and its contents cannot be read or edited.